An administrator who has to bring Claude Code to a whole organization usually faces three jobs: setting it up, governing how it is used, and rolling it out to people. Claude Academy treats all three together, end to end, in one place. That page is titled "Set up and govern Claude Code," and it is the starting point when the goal is an organization-wide deployment of Claude Code.